**Clearing up a misconception: "It only thinks one word at a time"**

**The situation.** A teacher is preparing a class discussion about AI and has been trying out Claude. She notices the pause after she sends a message, when the AI seems to be "thinking," and she has read that the reply is written word by word. Her draft slide says: "An AI like Claude thinks one word at a time, so what it does is simple."

**What is wrong with the first half.** The slide takes a fact about writing and applies it to thinking. An AI model like Claude does write its response one word at a time. It does not think one word at a time.

**What is wrong with the second half.** Calling the process simple understates it. The prediction mechanism in AI models like Claude is far more complex than most people would expect.

**A corrected slide.** "An AI like Claude writes one word at a time, but it doesn't think one word at a time. The mechanism is much more complex than you'd think."

**Where to send the class.** Claude Academy has a video tutorial on this topic called "What happens when you talk to AI?" It is 5 minutes long and walks through what is happening under the hood during the pause that the teacher noticed, between sending a message and getting a reply. The video also breaks down the prediction process behind AI outputs and explains how a person can better interpret the responses that an AI such as Claude returns.